**Refreshing a preview pane on each `event_delta`**

Imagine a terminal program that redraws the agent's partial answer whenever a Claude Managed Agents stream, opened with `agent.message` in `EventDeltas`, emits an `event_delta`. It needs the full text written so far, and the Anthropic Go SDK builds that string when it is fed every streamed event. The tool for this is the beta type `anthropic.BetaManagedAgentsEventAccumulator`, declared with a plain `var`.

```go
var acc anthropic.BetaManagedAgentsEventAccumulator

// for every event on the stream:
acc.Accumulate(event)

// when the event is an event_delta:
fmt.Println(acc.AgentMessageText(event.EventID))
```